`org_cowork_enabled`, `org_cowork_disabled`, `org_cowork_mcp_always_allow_enabled`, `org_cowork_mcp_always_allow_disabled`, `org_cowork_otlp_settings_updated`, `org_cowork_remote_enabled` and `org_cowork_remote_disabled` are Claude Compliance API activities about an organization's Cowork settings, and they share a common set of fields. Each includes a non-optional `actor`, which takes one of several forms such as `APIActor`, `UserActor` or `UnauthenticatedUserActor`. The fields `type`, `id`, `created_at`, `organization_id` and `organization_uuid` are optional on all seven.